**When is it reasonable to choose "Never" as the expiration for a Claude API key? We keep our credentials in a secrets manager already.**

Your setup is the intended case, provided that you also handle rotation. The **Never** option for a Developer API key is meant for keys that you keep in a secrets manager and rotate yourself. You choose it when creating the key in the Claude Console, and the expiration can't be changed later.

The option isn't always there. When the organization has a maximum expiration policy, the Console doesn't offer **Never**, and it caps both the presets (3 hours, 1 day, 7 days, 30 days) and custom dates at that maximum. In that case, choose an expiration within the limit and create a replacement key before it runs out.